# Decision guide: which transparency log check answers your question?

The transparency log (beta) for Access Transparency on Claude Platform is read through the Compliance API. Events are stored as leaves, and Anthropic publishes signed checkpoints that commit to all leaves so far. Different questions call for different evidence.

| Question | What to use |
|---|---|
| Is this event in the log as I received it? | Inclusion proof |
| Has the history I saw earlier only grown? | Consistency proof from your saved checkpoint |
| Did this checkpoint come from Anthropic's log? | Signature by a key among the published key fingerprints |
| What is the full set of committed events? | Entry bundles |
| Was every access recorded, and accurately? | The log cannot answer this |

**Inclusion proof.** It places one event at its position under a checkpoint, establishing that the event's leaf fields match what Anthropic committed, byte for byte. Its reach ends with the event you were served. It does not show that the Activity Feed listed every leaf.

**Entry bundles.** These contain every leaf, so read them directly when you need the complete committed set.

**Consistency proof.** It shows that a newer checkpoint is an append-only extension of an older one. Your defense against rewritten history depends on the checkpoints you hold on to. Verification against one of them fails if a committed event is later deleted or rewritten, or if you are served a history that differs from the earlier one. Nothing can be slipped into history you have already verified.

**Outside the log's scope.** The proofs establish only that what Anthropic committed has stayed unchanged. They do not establish that all accesses were recorded or that a recorded event describes its access correctly. The log also leaves Access Transparency's coverage and the arrival time of events as they were.